**Can I give my authorization server route its own TLS settings in the MCP tunnel proxy for Claude Enterprise? Also, is `upstream.tls.ca_file` one literal key?**

The proxy settings are shared by all routes, so a change made for the authorization server applies alongside your other servers. Keep whatever they need. The settings live under `gateway.config` in chart values, or in `config/mcp-proxy.yaml` on Docker Compose.

Each dot marks a level of nesting. `upstream.tls.ca_file` means `ca_file` inside `tls` inside `upstream`. Likewise, `upstream.tls.include_system_cas` is written as:

```yaml
upstream:
  tls:
    include_system_cas: true
```

If the configuration already contains an `upstream` key, add to that one.